When a user has a new policy ready to insert into an employee handbook, or types "update the handbook", "add this to the handbook" or "handbook change", Anthropic's Employment Counsel plugin has a skill meant for that request. The job is to compare the proposed wording with the handbook as it stands and to point out ripple effects and consequences for state supplements. That skill is `handbook-updates`, found under employment-legal in the anthropics/claude-for-legal repository on GitHub.